`restock`, a skill in Anthropic's Small Business plugin, has two fallbacks for missing connectors. Without a mail connector (Gmail or Microsoft 365), the purchase order (PO) and the vendor email are files the owner sends by hand, which the skill counts as a complete outcome. Without a ledger connector, the coded memo recording the spend comes out as an import file and a summary alongside the PO. The three-way match of bill, PO and receiving ticket then happens later, by hand.